**Q: I'd guess only edits to a memory get versioned, while creating or deleting one leaves no record. Correct?**

All three leave a record. In a Claude Managed Agents memory store (public beta), every mutation of a memory produces a memory version: an immutable snapshot whose ID starts with `memver_` and which is scoped to that one memory. Its `operation` field says which kind of change caused it, with three possible values: `created`, `modified` or `deleted`. A note that gets written, revised twice and then removed therefore yields four versions: one `created`, two `modified` and one `deleted`. This is also why removing a leaked secret involves redacting the affected versions as well as deleting the memory.